With one afternoon left before a demo, a solo developer wants the smallest possible proof that a Claude agent can draft chess-lesson plans and show its progress live. He keeps trying to open a stream first and cannot tell which pieces have to exist before it.

For Claude Managed Agents, the minimal end-to-end code path has four steps in this order:

```
agent -> environment -> session -> stream
```

The agent comes first, then the environment, then the session, and the stream of events comes at the end. His demo code should follow that sequence: set up the lesson-planning agent, set up an environment, start a session, and read the stream to display progress. The Managed Agents quickstart, under `https://platform.claude.com/docs/en/managed-agents/` on platform.claude.com, walks through exactly this path from start to finish.